**`<w:ins>` and `<w:del>` in Word XML**

`<w:ins>` and `<w:del>` are the tags for tracked changes in a .docx file's XML: the first wraps insertions and the second wraps deletions. In the examples of the docx skill in Anthropic's claude-agent-sdk-demos repository, both contain a `<w:r>` run. Deleted text sits in `<w:delText>` within that run, while inserted text, like normal text, sits in `<w:t>`:

```xml
<w:del><w:r><w:delText>30</w:delText></w:r></w:del><w:ins><w:r><w:t>60</w:t></w:r></w:ins>
```